**Migration diary: moving a Java service off `files-api-2025-04-14`**

*Monday.* Nothing forces this change. The Claude Files API is out of beta and needs no beta header, but requests that send `anthropic-beta: files-api-2025-04-14` continue to work and get the beta shapes. For us that means lists shaped `{ data, has_more, first_id, last_id }`, paging by `before_id` and `after_id`, a mandatory `Content-Type` on the uploaded file part, and no `expires_at` on file objects. We want `expires_at`, and it is returned only when the header is absent.

*Tuesday.* I removed the beta name from our code, yet the old shapes kept arriving. We call `client.beta().files()` on a Java SDK release older than 2.59.0, and earlier releases send the header from the beta namespace even with no beta names passed. Staying in that namespace would work only on a release that has stopped sending it. I switched to the stable namespace, `client.files()`.

*Wednesday.* Our paging loop failed with a 400 error, because `after_id` and `before_id` are rejected without the header. Lists now return `{ data, next_page }`, and `next_page` goes back as the `page` query parameter. I replaced the loop with the SDK's auto-pagination helpers. The job that checks known files now passes up to 100 `ids[]` in a request.

*Thursday.* Every file object carries `expires_at`. Files uploaded with `expires_in_seconds` show an RFC 3339 timestamp. The others show `null` and persist until `DELETE /v1/files/{file_id}`. `Content-Type` became optional, with the type detected when it is omitted.

*Friday.* Notes for other teams on the same rename:

| SDK | From | To |
| --- | --- | --- |
| Python, TypeScript, Ruby | `client.beta.files` | `client.files` |
| C#, Go | `client.Beta.Files` | `client.Files` |
| Java, Rust | `client.beta().files()` | `client.files()` |
| PHP | `$client->beta->files` | `$client->files` |